`enforcement_status` and `enforcement_actions` are fields on Claude Platform user profiles, which tell Anthropic which of your end customers an API request is for. Added on October 21, 2026, the two fields show whether Anthropic has restricted or banned one of those customers. To find profiles with an open restriction or ban, list your profiles with the `enforcement_status[]` filter.